A chief of staff is drawing up who will be accountable for bringing AI into every stage of software delivery. Anthropic's "The path to an AI-native SDLC" (December 17, 2026) says most organizations need these owners:

- An executive sponsor for engineering, security and assurance
- A product owner for the specs and the intent, where the intent states what to build
- A tech lead who writes the review policy
- A security lead, involved from the start
- A platform engineer and a release or change manager, who build and run the approval gates

Assigning owners is part of Step 1, agreeing on overall targets. The article's reason for that step is that engineering, security, product and release must align on the same targets and outcomes, or teams can start working at cross purposes.